**Q: My notes say I must send the `ce-plugins` beta header or listing plugin marketplaces won't work. Do I really need it on every call?**

You don't. On the Claude API's List Plugin Marketplaces endpoint, the `anthropic-beta: ce-plugins-2026-09-01` header is accepted but optional, so requests that include it are fine. The requirement runs the other way: a request that leaves out that beta header has to send the `anthropic-version` header. This call omits the beta header and supplies the version:

```bash
curl https://api.anthropic.com/v1/organizations/plugin_marketplaces \
    -H 'anthropic-version: 2026-10-21' \
    -H "Authorization: Bearer $ANTHROPIC_API_KEY"
```

Avoid sending neither header. With or without the beta header, the Plugins API serves Claude Enterprise organizations only, excluding those with HIPAA readiness enabled.